# How to Prepare for a 1:1 with Wispr Flow and Claude

Prepping for a 1:1 is one of the uses named in the Claude marketplace listing for Wispr Flow, an integration that lets Claude work with the meetings, notes and tasks in a Wispr Flow account. The steps below arrange the capabilities that the listing describes around that use.

1. **Set up Wispr Flow and connect it.** The listing sends people to wisprflow.ai to get started with Wispr Flow, and it carries an "Add to Claude" link.
2. **Find the meeting.** Ask Claude to look up upcoming meetings or to resolve the calendar invite for the 1:1. The integration's calendar tools, which are named operations exposed to Claude, are `search_calendar_events`, `get_calendar_event` and `resolve_calendar_link`.
3. **Check earlier notes.** Ask Claude to search scratchpad notes and reference them alongside the meeting history. The two tools for notes are `search_scratchpad_notes` and `get_scratchpad_note`.
4. **Review action items.** Ask Claude to search existing action items and to update any that have changed.
5. **Ask for the prep.** The listing includes preparing before walking into a meeting among its calendar capabilities.
6. **Record follow-ups afterward.** Ask Claude to create action items for what was agreed, so that the follow-ups are tracked.

Two other situations appear beside the 1:1 in Wispr Flow's listing: recapping a standup and chasing down a decision from three weeks ago.